Messages and tool use tell a client what the agent is doing, while iteration loops and grader feedback tell it how the work is being judged against the rubric. Claude Managed Agents (beta) surfaces both on the event stream of a session that has an outcome. The first kind of information arrives as `agent.*` events. The second kind, which a session that is not outcome-oriented never emits, arrives as `span.outcome_evaluation_*` events.